Claude Code is described in Anthropic's article "Build responsive web layouts" (October 10, 2025) as a command-line tool built for refactoring responsive layouts in large codebases. It analyzes the existing stylesheets across a codebase, identifies viewport-specific issues and implements fixes directly in the files. According to the article, using it requires npm installation and API access. The installation command given there is:

```
npm install -g @anthropic-ai/claude-code
```